**Questions and answers: compatibility in the Claude Agent SDK for TypeScript**

*Which versions of zod does the SDK accept as a peer dependency?*
Version 0.1.10 of the Claude Agent SDK for TypeScript declared zod `^3.24.1` as a peer dependency. Version 0.1.71 widened the choice by adding zod `^4.0.0` alongside it.

*Did the arrival of zod 4 force projects off zod 3?*
It did not. The `^4.0.0` range in 0.1.71 was an option in addition to `^3.24.1`, so a project could use either. A project that wants zod 4 should use SDK 0.1.71 or later, since that release first listed it.

*How can a script find out which Claude Code CLI version goes with an installed SDK?*
It can read the `claudeCodeVersion` field in the SDK's `package.json`. Version 0.2.6 added this field so that the compatible CLI version could be determined programmatically.

*How were beta features switched on?*
Version 0.1.58 introduced an option named `betas` for enabling them.

*Which beta did that release support, and on which models?*
As of 0.1.58, the supported value was `'context-1m-2025-08-07'`. It provided a context window of 1M tokens, and the models named for it were Sonnet 4 and Sonnet 4.5.

*What is the earliest version that has all three: `betas`, the zod 4 option and `claudeCodeVersion`?*
The `betas` option dates from 0.1.58, the zod `^4.0.0` option from 0.1.71 and the `claudeCodeVersion` field from 0.2.6. Version 0.2.6 was therefore the first release to include the whole set.